**A tiny message under my Claude Code prompt said "this model isn't recognized" and nothing more. Where can I read the whole thing?**

That is the short form of a configuration warning. To read the full text of a short-form warning that appeared below the prompt, run `/notifications`, provided your session has that command.

`/notifications` can omit a warning that you saw in an earlier session. In that case, run `/status` and look in its **System diagnostics** section. Warnings given at startup have their own places: in an interactive session, check below the startup banner first and then the debug log.